If the workloads in a SPIFFE deployment hold only X.509-SVIDs, they cannot yet federate with Anthropic, because Workload Identity Federation for the Claude API does not accept that credential type. What the workload has to present is its SPIFFE identity in the form of a regular signed JSON Web Token. SPIFFE, the CNCF workload identity standard, calls that token a JWT-SVID, and having one available is a prerequisite for the setup.